**Q: Shape of a successful `server/discover` reply in MCP?**

It is a `DiscoverResultResponse`, as defined in Model Context Protocol (MCP) version 2026-07-28. The envelope has three members: `jsonrpc` with the value `"2.0"`, an `id`, and a `result` whose type is `DiscoverResult`. Everything the server advertises, including versions, capabilities and caching hints, lives inside `result`:

```json
{
  "jsonrpc": "2.0",
  "id": "discover-1",
  "result": {
    "resultType": "complete",
    "supportedVersions": ["2026-07-28"],
    "capabilities": {
      "tools": {},
      "resources": {}
    },
    "_meta": {
      "io.modelcontextprotocol/serverInfo": {
        "name": "ExampleServer",
        "version": "1.0.0"
      }
    },
    "ttlMs": 3600000,
    "cacheScope": "public"
  }
}
```

Keep the two type names apart: `DiscoverResultResponse` is the whole JSON-RPC message, while `DiscoverResult` is only the payload it wraps.